# How to Wire Bundled MCP Servers into a Plugin

These steps follow enterprise-devops, the invented Claude Code plugin in the advanced example of the plugin-structure skill (plugin-dev plugin, repository anthropics/claude-plugins-official). The sample ships three MCP servers, programs that its commands and agents use to work with Kubernetes, Terraform and GitHub Actions.

1. **Point the manifest at the configuration file.** In `plugin.json`, the sample sets `"mcpServers": "./.mcp.json"`. The value is a string path, relative and starting with `./`, the same form that `"hooks": "./hooks/hooks.json"` uses.

2. **Declare each server by name.** The `.mcp.json` file has a top-level `mcpServers` object, and every named entry carries `command`, `args` and `env`. The sample runs `kubernetes` and `github-actions` with `node`, and `terraform` with `python`.

3. **Locate the script portably.** In `args`, start the path with `${CLAUDE_PLUGIN_ROOT}`, the variable for portable path references to files inside the plugin.

4. **Pass settings and credentials by reference.** Values in `env` name environment variables, as the `github-actions` entry does with `"GITHUB_TOKEN": "${GITHUB_TOKEN}"`.

5. **Add a fallback where one is wanted.** The form `${VAR:-default}` supplies a fallback value. The sample uses it once, for `K8S_NAMESPACE`, where the fallback is the word `default`.

Here is the file reduced to its `kubernetes` entry, which shows steps 2 to 5:

```json
{
  "mcpServers": {
    "kubernetes": {
      "command": "node",
      "args": ["${CLAUDE_PLUGIN_ROOT}/servers/kubernetes-mcp/index.js"],
      "env": {
        "KUBECONFIG": "${KUBECONFIG}",
        "K8S_NAMESPACE": "${K8S_NAMESPACE:-default}"
      }
    }
  }
}
```